**Q: Our staff use Claude Desktop on 3P with single sign-on. Is there a setting that decides whether the login opens in a browser or goes through the operating system's Microsoft sign-in?**

That setting is `inferenceIdpAuthFlow`, an enum configuration key in Claude Desktop on third-party (3P), available since version 2.7032.0. It controls how the sign-in at your identity provider runs, and it takes one of two values. `browser` sends the user through the system browser, and it is what you get if you leave the key unset. `broker` hands the sign-in to the Microsoft Entra broker of the operating system. The broker requires Microsoft Entra ID and runs on Windows and macOS; it does not work on Linux.